**Error code `compliance_api_in_use`**

`compliance_api_in_use` is an error code of the Claude API endpoint Update Compliance Settings, `POST /v1/organizations/compliance_settings`, and it comes with HTTP status 400. It can be returned when a request sets `state` to `disabled`, would turn the Compliance API off, and the organization has a feature that requires the Compliance API. The error message says which feature is involved. For help, contact Anthropic support.